Marcus, a junior analyst, likes a software company and has been told to write his idea down properly before anyone discusses it. He is unsure what a complete write-up needs.

The thesis-tracker skill, part of the equity-research plugin in Anthropic's anthropics/financial-services repository, tells Claude to record eight items for a new investment thesis. They are the company name and ticker; the position, Long or Short; a thesis statement of 1-2 sentences; 3-5 key pillars, which are the supporting arguments; 3-5 key risks that would invalidate the thesis; catalysts, meaning upcoming events that could prove or disprove it; a target price or valuation, showing what the stock is worth if the thesis plays out; and a stop-loss trigger, the thing that would prompt an exit.

The skill's sample statement reads: "Long ACME — margin expansion from pricing power + operating leverage as mix shifts to software".